Mei is scoping a sprint. Her team wants its Model Context Protocol (MCP) server to hand out packaged workflow instructions to agents, and she needs to know how many new handlers to put on the board and which of them can wait.

The MCP Skills Extension proposal (SEP-2640, created 2026-04-23) defines three protocol methods for serving skills, which are directories of agent instructions. Two are required of every server that declares the extension: `skills/list`, which enumerates the server's skills, and `skills/get`, which returns one skill's entry by URI. The third, `resources/directory/read`, lists the direct children of a directory resource and is optional. Mei therefore schedules `skills/list` and `skills/get` before her server declares the extension, and she can leave `resources/directory/read` for a later sprint or omit it.